**Avoiding the loss of text boxes, shapes and slicers**

An uploaded workbook loses its text boxes, shapes and slicers when openpyxl saves it, Anthropic's xlsx skill warns. When a file contains them, the skill gives Claude two options: inform the user, or make the change by editing the sheet XML directly. Finding out whether they are present comes first. Claude searches `xl/drawings/` for `<xdr:sp `, keeping the space at the end, and checks whether the file has an `xl/slicers/` part.